**Directory traversal attacks against the memory tool**

A directory traversal attack uses a crafted path to reach files outside the intended directory. For the Claude API's memory tool, where Claude requests file operations and the application executes them, the intended directory is `/memories`. The malicious path `/memories/../../secrets.env` shows the danger, since it can reach a file beyond that directory. An implementation must therefore validate each path in each command. That covers `path` in `view`, `create`, `str_replace`, `insert` and `delete`, plus both `old_path` and `new_path` in `rename`.